No client ID and no client secret accompany the POST that Anthropic makes to your OAuth token endpoint for an agent in Claude Managed Agents. The body is `application/x-www-form-urlencoded`, its `grant_type` is `urn:ietf:params:oauth:grant-type:jwt-bearer`, and `resource` repeats what your protected resource metadata declares. Your handler should cope with a missing `scope`. The JWT to verify, a workload authorization grant (beta), is found in the `assertion` parameter.